A contractor is leaving a music-licensing company, and the developer wants to replace the shared key that proves requests to their screening server are genuine. Her draft plan runs both keys side by side for a week.

Inference hooks for Claude Enterprise offer no such overlap. The signing secret, which the AI security server uses to verify signed requests, is replaced with **Rotate secret** under **Request signing**. For an organization with no secret yet, the same button reads **Generate secret** and creates the first one.

Rotation cuts over immediately. The new secret is revealed once, so she must capture it then. The old one can no longer be retrieved, and no request is ever signed with both. Requests signed with the previous secret can still arrive briefly afterward, so the server has to handle that switchover. Rotating while the circuit breaker is tripped also stops its automatic recovery.